Finding out how an organization uses Claude can involve moving between dashboard tabs or exporting the data. On the Enterprise plan there is a conversational route as well: a person writes the question in everyday wording and Claude answers it. Anthropic's name for this way of querying organizational usage is Analytics Chat.